**Decision guide: fixing "No LLM gateway" in a Claude Code background session**

An LLM gateway is addressed through `ANTHROPIC_BASE_URL`. When a background session never receives that address, its requests fail and this message appears in place of Claude's reply:

```text
No LLM gateway: a gateway set in your shell isn't passed to a session opened from another folder. To fix, run `claude respawn abc12345` from ~/project in another terminal where your gateway is set, or set ANTHROPIC_BASE_URL and its API key or token in a settings file's env block.
```

It occurs when you dispatched, woke or restarted the session from a folder other than the one named, while `ANTHROPIC_BASE_URL` was set to your gateway. Before v2.1.302, the same situation produced a sign-in error such as `Not logged in · Please run /login`, with no folder named.

The fix depends on where the gateway was set.

**Did you use agent view in a project whose settings set the gateway?** Put `ANTHROPIC_BASE_URL` and its API key or token in the `env` block of a file that a respawned session reads: `~/.claude/settings.json`, or `.claude/settings.local.json` in the session's own project. Then run `claude respawn <id>` from any folder.

**Did you export the gateway in your terminal?** Use a terminal where the variables are exported, move to the folder the message names, and respawn. The session restarts from its saved conversation.

```bash
cd ~/project
claude respawn abc12345
```

This second route has a precondition. The gateway reaches the session only when the supervisor was itself started from a shell that exported the same gateway. If it wasn't, restart the supervisor from that terminal and run the respawn command again.